The Equibles plugin, a stock research plugin in the Claude marketplace, dates and sources the numbers it provides, according to its own listing. The listing's wording is "every figure dated and sourced." That claim closes a description that spans prices, options, financials, filings with line citations, earnings calls, 13F and insider ownership, screens and valuations, all drawn from live market data.